A batch job with 2 million input tokens and 1 million output tokens costs $35 at Claude Fable 5.1's batch rates of $5/$25 per MTok, and $28 at the newer $4/$20. Standard calls get cheaper in the same upgrade, from $10/$50 to $8/$40, and cache reads go from $0.25 to $0.20 (0.025x either way). The lower rates belong to Claude Fable 5.2 (`claude-fable-5-2`), where cache writes run $10 per MTok for 5 minutes or $16 for 1 hour.